Input and output prices both rise when an application replaces `claude-sonnet-5`, `claude-sonnet-5-5` or `claude-sonnet-5-6` with the model ID `claude-opus-5-6`. Those three IDs belong to Claude Sonnet 5, Claude Sonnet 5.5 and Claude Sonnet 5.6, each of which is priced below Claude Opus 5.6 for input as well as for output.